Developers can define new agents quickly when the building blocks already exist and only have to be selected. Those blocks might be separate modules covering web search, database queries and email composition, along with prompt templates written for particular roles or for analytical, creative and technical styles of reasoning. Anthropic gives this illustration of the modular composition pattern in "Building effective AI agents," its guide to agent design.